**`planning_match` and its guard condition**

`planning_match` holds the result of a regular expression search in the Claude Cookbook notebook "Generate synthetic test data for your prompt template". The Python code looks through `result`, Claude's output, for the plan enclosed in `<planning>` tags, and uses `re.DOTALL` so the match can span lines. The notebook saves what it finds only when a match exists and `planning_text` is still empty. A plan that was stored earlier, including one you have edited, is therefore left as it is.

```python
planning_match = re.search(r"<planning>(.*?)</planning>", result, re.DOTALL)
if planning_match and not planning_text:
    planning_text = "<planning>\n" + planning_match.group(1).strip() + "\n</planning>"
```